**Tracing a browser result back to its member**

Reading a transcript from a custom browser driver (beta, Python or TypeScript SDK), you can work out the kind of call from the result's shape. A short confirmation like `Clicked.`, perhaps followed by another text block with the driver's own line, points to an action member. The text `(empty)` means a string member such as `get_page_text` returned an empty string; a non-empty one appears as returned. A line of the form `Navigated to {url} — {title} (HTTP {status})` is from `navigate`, and one image block is from `zoom` or `screenshot`.